# Review checklist for a script that generates a `.docx` file

The resume-generator demo in anthropics/claude-agent-sdk-demos generates a JavaScript file that builds a resume with the `docx` library and then runs it. These questions check such a script against rules in the demo's `docx-js.md` tutorial.

**Text and fonts**

1. Is a default font set? The tutorial says to always set one through `styles.default.document.run.font`, recommends Arial, and asks for custom styles to create visual hierarchy.
2. Does any string use `\n` as a line break? It should not, because each line gets its own Paragraph.
3. Is all text wrapped in `TextRun` objects within a Paragraph's `children`? A text property placed directly on the Paragraph is ruled out.

**Symbols**

4. Do symbol codes match the tutorial's list? It gives `"00A9"` for ©, `"00AE"` for ®, `"2122"` for ™, `"00B0"` for °, `"F070"` for ✓, `"F0FC"` for ✗ and `"2022"` for •. That last symbol must not be used to imitate list bullets.

**Tables**

5. Does each table have a `columnWidths` array as well as a width on every cell? Both are needed for compatibility.
6. Are borders on the cells rather than the table, and margins on the table rather than the cells?
7. Does every cell contain at least one Paragraph?

**Headers and footers**

8. Are they defined on the section, as `headers: { default: new Header({ children: [...] }) }` and `footers: { default: new Footer({ children: [...] }) }`?
9. Where a "Page X of Y" footer is wanted, does it use the page number constants?

```javascript
new Paragraph({
  alignment: AlignmentType.CENTER,
  children: [new TextRun("Page "), new TextRun({ children: [PageNumber.CURRENT] }), new TextRun(" of "), new TextRun({ children: [PageNumber.TOTAL_PAGES] })]
})
```